A session budget in Claude Managed Agents is the mechanism for enforcing a spend limit. The platform runs a gate before each model request, checking whether the consumed list cost has reached the cap, and the session goes idle with `stop_reason: budget_reached` when it pauses there. Because that check sits in front of every model request, a budget is the tool to use instead of polling usage from client code and sending `user.interrupt` yourself.